`/ai-governance-legal:matter-workspace switch <slug>` sets the active matter in the AI Governance plugin of Anthropic's claude-for-legal repository, where a slug is the lowercase, hyphenated name of a matter folder. The matter-workspace skill gives Claude three steps. It first confirms that `matters/<slug>/matter.md` exists, and offers `/ai-governance-legal:matter-workspace new <slug>` when the file is missing. It then edits the `Active matter:` line in the practice-level CLAUDE.md so that it reads `Active matter: <slug>`. Last, it shows the user the matter.md summary so they can confirm they are on the right matter.